A surveying firm wants an assistant to unzip map tiles, rename them and run a conversion script. The developer's prototype runs whatever commands come back on a spare office laptop, and he'd like those commands to run somewhere separate.

Claude Managed Agents runs them in the container, an isolated compute instance where the agent's tools execute: bash commands, file operations and code. He defines the configuration for provisioning it with an environment template at `/v1/environments` and references that environment when starting a session at `/v1/sessions`. The container itself has no endpoint.

Only the tools execute in the container. The agent loop, which is Claude plus its tool calls, runs on Anthropic's orchestration layer and acts on the container through tool calls. His unzip and rename commands therefore run in the container, while the loop that issues them runs outside it.